**How do I add the mail password to the Kubernetes Secret for self-hosted Claude Managed Agents without wiping its other keys or leaving it in my bash history?**

Run this command on its own, type the password, and press Enter. Entering it this way keeps it out of your shell history:

```bash
IFS= read -rs SMTP_PASSWORD
```

Next, base64-encode it and merge it into the `cma-server-keys` Secret, which keeps the Secret's other keys:

```bash
[ -n "$SMTP_PASSWORD" ] && printf '{"data":{"CMA_MAIL__PASSWORD":"%s"}}' "$(printf %s "$SMTP_PASSWORD" | base64 | tr -d '\n')" \
  | kubectl -n cma-server patch secret cma-server-keys --type merge --patch-file /dev/stdin
unset SMTP_PASSWORD
```

Success prints `patched`. If `server.secretName` is set, use that name in place of `cma-server-keys`. A values file with `earlierNames: true` uses the earlier object and command names, so look those up first.